A geology firm's core-sample report drafter copies a secret string from the Azure portal for each model it uses. The team is about to add a Claude Mythos model and planned to repeat that habit.

Claude in Microsoft Foundry supports two authentication methods, API keys and Microsoft Entra ID tokens, and Claude Mythos models should be accessed with Entra ID tokens. The address format doesn't change, as both methods use `https://{resource}.services.ai.azure.com/anthropic/v1/*`.

Enable Entra ID authentication for the Foundry resource, obtain a token, and send it as `Authorization: Bearer {TOKEN}`. In the Python SDK, after `pip install azure-identity`, pass the client a token provider:

```python
from anthropic import AnthropicFoundry
from azure.identity import DefaultAzureCredential, get_bearer_token_provider

token_provider = get_bearer_token_provider(
    DefaultAzureCredential(), "https://ai.azure.com/.default"
)
client = AnthropicFoundry(
    resource="example-resource",
    azure_ad_token_provider=token_provider,
)
```